The `limit` parameter on a Spend Limits API list call sets the page size when the call is made through the SDK or the `ant` CLI. It does not cap the total, because both tools fetch further pages as you go through the results. In this Python SDK example for a Claude Enterprise organization, the page size is 20, yet the loop continues through every member:

```python
client = anthropic.Anthropic()

for effective_limit in client.beta.organization.spend_limits.effective.list(limit=20):
    print(effective_limit.period_to_date_spend)
```